A support operations lead, Dana, has a setup in which one model call sorts bug reports and another call is asked to throw out duplicates and keep only the urgent ones. She is paying tokens for what amounts to list handling.

Claude Code dynamic workflows take that step away from the model. A workflow is a JavaScript orchestration script that Claude writes to spawn subagents, and between the agent calls it uses plain JavaScript. Filtering, deduplication, merging, and loops all happen in ordinary code, so they are exact, instant, and free of token cost. In a fact-check workflow, for example, routing only the confirmed verdicts to skeptic agents costs zero tokens. For Dana, agents judge how urgent each report is, and the script's own code then filters and merges the results. The subagents themselves still consume tokens.